**When `session.files_synced` fires, and when it doesn't**

`session.files_synced` arrives once a self-hosted Claude Managed Agents server has finished copying the outputs of an agent's turn. A turn that left the outputs unchanged produces no such event at all. For that reason a client can't wait on it without a bound, and should set a limit such as 5 minutes. The event is in preview, is subject to change, and requires the `self-hosted-files-2026-12-09` beta.